**Q: Where can I actually see my MCP server's forms and links show up in Claude's chat apps and local Claude Code?**

On Model Context Protocol (MCP) specification version 2026-07-28, Claude shows these elicitation requests from a remote server in:

- Chat conversations on claude.ai and in the desktop and mobile apps, when the call declares `elicitation`.
- Interactive Claude Code terminal sessions and local sessions in the desktop app's Code tab, for servers added to Claude Code directly.
- Local Code tab sessions in the desktop app for servers added to Claude as connectors, when the call declares `elicitation`.
- The Claude Code extension for VS Code, version 2.1.346 or later.

Older versions of the mobile apps don't always show a request, so update the app before testing there.